**Worked example: reviewing a GoHighLevel pipeline with MakeBox's Sales Pipeline plugin**

A sales manager has added Sales Pipeline for GoHighLevel, a MakeBox plugin from the Claude plugin marketplace, and makes four requests in a row. Each one matches a different skill, which is a part of the plugin meant for one kind of task.

1. *"Show me my pipeline."* This fits `show-pipeline-board`, the skill for requests to see the pipeline, deals, opportunities, stages or what is open. It presents the GoHighLevel sales pipeline as a board with stages, deals, values and days in stage.

2. *"What's stalled?"* Questions about what is stuck, stalled, old or forgotten belong to `find-stuck-deals`. The skill finds deals that have stayed in one stage too long and explains what holds each of them.

3. *"What should I do with this one?"* Having picked one deal from that list, the manager reaches `plan-next-step`. It reads everything about that single deal and states the next step to take, with a message or task ready. The same skill handles requests for a deal summary or for how to move a deal forward.

4. *"Move it to the next stage."* Changes to deals go through `update-deals`. Besides moving a deal to another stage, it can change a deal's value, owner or close date, mark it won or lost, or add a new deal. Each of these happens only after approval, so the deal stays in its current stage until the manager approves the move.